A restaurant franchise group keeps one Claude organization per chain, all under a single parent. Its developer loops over the chains, downloads each one's spending separately, and glues the files together, which breaks whenever a chain is added.

With Centralized Management, one call path replaces the loop. The developer creates an API key at the level of the parent organization and gives it the `read:analytics` scope. Used with the Usage and Cost Analytics API, which is in beta, that key can read usage and cost across the parent's child organizations and deliver them in one report.

Three conditions go together here: the group has Centralized Management, the key is created at the parent rather than in one chain's organization, and the request goes through the Usage and Cost Analytics API.